`ANTHROPIC_ENVIRONMENT_ID` is one of two environment variables that the flags of `ant beta:worker poll` fall back to, the other being `ANTHROPIC_ENVIRONMENT_KEY`. The command is the `ant` CLI worker for self-hosted Claude Managed Agents, and with both variables set it needs neither value on the command line:

```sh
ant beta:worker poll --workdir /workspace
```

An explicit `--environment-key` takes precedence over the variable. When the process receives SIGTERM or SIGINT, it drains its in-flight work and then exits cleanly.